**Triage help: run ended with `program_error`. Where do I start looking?**

In Claude Managed Agents (beta), `program_error` on a workflow run's `result` means that the workflow itself, the program the agent wrote to run other agents, failed. There are three causes to check:

1. The workflow's code failed.
2. The workflow broke a rule for workflows. Limits are excluded here; going over one produces a different error type.
3. One of the run's threads failed or couldn't be created, and the workflow let that end the run.

Begin with the `message` in the `error`, which is safe to log. For the third cause, read the events of the run's threads to find the one that failed.